**Toolsets, advisor, tool search and wait in the Claude Messages API (beta)**

`BetaBrowserToolset20260801` and `BetaComputerToolset20260801` are the browser and computer toolsets accepted in the `tools` array of the beta `POST /v1/messages` endpoint. `BetaMCPToolset` is the MCP toolset, and its name carries no date. `BetaAdvisorTool20260301` is the advisor tool, while `BetaWaitTool20261101` is the wait tool. Tool search has two variants, `BetaToolSearchToolBM25_20251119` for BM25 and `BetaToolSearchToolRegex20251119` for regex. All of these are members of `BetaToolUnion`, the element type of `tools`.